**Q: Our plugin marketplace sets `metadata.pluginRoot`, and some of the plugins stored there stopped loading in Claude Desktop. What should `source` look like now?**

It has to start with `./` and give the plugin's full path from the marketplace's root. Claude Desktop v19.9903.0 (2026-12-10) made this change for third-party (3P) deployments: in a marketplace that sets `metadata.pluginRoot`, a plugin stored there loads only if its `source` meets both requirements. For example, a plugin kept in the folder `plugins/reports` under the marketplace's root needs a `source` of `./plugins/reports`. Administrators were told to correct other entries before computers updated. For the plugins that fail now, check each `source` for a missing `./` or a shortened path.